**Can my shortcut make a new mobile Claude Code session default to plan mode?**

Add the optional `mode` parameter to the new-session link:

```
claude://code/new?mode=plan
```

On the Claude mobile apps for iOS and Android, `mode` pre-selects the session mode in the new-session composer. It accepts two values, `plan` or `code`. If the mode you ask for isn't available on the user's plan, the parameter is ignored, so a shortcut shared with other people may not pre-select it for everyone. You can combine `mode` with `q`, `repo`, and `branch`. The link also depends on the account having Claude Code access, and it won't work otherwise.